At Mei's company, engineers sign in to AWS through SSO. She already let Claude Code's shell commands read her AWS folder, yet `aws` still fails when Claude runs it with her profile.

Claude Code's Bash sandboxing limits where Claude's shell commands can write, and read access through `filesystem.allowRead` isn't enough for AWS profiles that assume a role or use SSO. These profiles also need the folder `~/.aws/cli/cache`, which Mei creates and adds to the sandbox's `filesystem.allowWrite` list. SSO needs `~/.aws/sso/cache` as well, so her list has two entries:

```json
["~/.aws/cli/cache", "~/.aws/sso/cache"]
```

The change carries a risk. Any sandboxed command can then replace the cached credentials, or leave a symlink there that later makes `aws` write a file outside the sandbox.